A translation agency's style-guide assistant routes requests among several Claude models, and one older workflow is pinned to claude-opus-4-5-20251101. The developer wants each answer to show the style rule behind it and wonders whether the router needs a list of models to skip.

It needs no such list for active models. Citations, the Claude API feature that returns the exact passages supporting each claim, is a stable feature, and all active Claude models support it. Supported models include:

- claude-fable-5-2
- claude-mythos-5-2
- claude-opus-5-6
- claude-sonnet-5-6
- claude-haiku-5-5
- claude-haiku-4-5-20251001
- claude-opus-4-5-20251101

The router can send the style guide as a document with `citations.enabled=true` to whichever of these models it selects, including the pinned one.